**Shutting down a sandbox mid-session without dropping memory changes**

Suppose a host must be drained while a Claude Managed Agents (beta) session is still working in a self-hosted per-session container. Memory files edited since the last sync exist only inside that container, and they reach the store through an upload that runs before exit. Killing the container skips the upload. Send a signal such as SIGTERM instead, provided that the entrypoint handles it by cancelling the `EnvironmentWorker`.